# Worked example: applying the `/portfolio-status` anomaly rules

The `/portfolio-status` skill in Anthropic's claude-for-legal litigation-legal plugin tests each logged matter against anomaly rules. Below, four hypothetical matters, none of them closed, are run through those checks.

**Matter A.** Its `next_deadline` was yesterday, `last_updated` is 70 days old, and `materiality` is `reserved`. Three flags follow. It is overdue because `next_deadline < today`, and stale because `last_updated < today - 30d`; both rules apply only when `status != closed`. It is also a stale reserve, since `materiality == reserved` and `last_updated < today - 60d`, and the skill treats reserve recalibration as likely overdue at that point.

**Matter B.** Here `conflicts.status` is `not-run`. Because the matter is not closed, conflicts are reported as unresolved, and a value of `pending` would give the same result. Had `conflicts.override.by` been populated, the rule `conflicts.override.by != null` would raise a separate flag that never auto-clears and remains until someone clears it manually.

**Matter C.** Its `risk` is `critical`, `outside_counsel.firm == null`, and `opened` is null. The first pair of values makes it high-risk uncovered, a rule that applies to `high` and `critical` matters. The null `opened` triggers the missing-fields check, which covers `risk`, `materiality`, `status`, `opened` and `conflicts.status`.

**Matter D.** Its `status` is `threatened` and `legal_hold.issued == false`. It is flagged for a legal hold gap under this rule:

```
status in [threatened, active, discovery, trial, appeal]
legal_hold.issued == false
```

Both conditions must hold. The skill includes `threatened` matters because, by its reasoning, the preservation duty attaches at reasonable anticipation of litigation.